Amara manages the product roadmap for an events company's desktop app. Her wish list for embedded Zoom meetings includes large broadcast sessions, audience votes, a question queue and a shared drawing board. She wonders which of these count as basics and which are extras.

The module map for the Electron Meeting SDK in the partner-built Zoom plugin for Claude (GitHub repository anthropics/knowledge-work-plugins) classes six modules as "Advanced/optional":

- `zoom_rawdata`
- `zoom_meeting_webinar`
- `zoom_meeting_ai_companion`
- `zoom_meeting_whiteboard`
- `zoom_meeting_polling`
- `zoom_meeting_qa`

By their names, the webinar, polling, Q&A and whiteboard modules match her four wishes, so all four fall in this group and outside the map's "Core meeting controls". Each module is listed as a file named `module-<name>.md`. Her engineers would look for `module-zoom_meeting_polling.md` for votes and `module-zoom_meeting_qa.md` for questions.